"Two turns, never one" is a rule in the `onboarding` skill of the Claude for Manufacturing plugin. The turn in which Claude first shows the full Plant context draft (the plant's configuration profile) has to end with a plain ask for a yes. Writing the block and rendering or publishing the config page happen only in a later turn, after an explicit yes given with the draft on screen. "Set us up," "carry on" and "use what you have" do not approve the draft, because nobody had seen it when those words were said.